How far a refund has progressed, what the shipping status of a return is, which items were returned, and what the outcome was are questions that a user can put to Claude in conversation. These return and RMA (return merchandise authorization) details come from the user's connected AfterShip data, through the Claude marketplace plugin named AfterShip Post-Purchase.